Before a biotech startup's admin tool relabels a claude.ai project, it should show the operator which cost center and team the project has now, and confirm the result afterward.

Those labels are Claude Enterprise project tags, pairs of a tag key and a value, and the beta Admin API can read them. In the Python SDK:

```python
client = anthropic.Anthropic()

project_tags = client.beta.organization.apps.projects.tags.retrieve(
    "claude_proj_01KGp4eZNug9ri4kE35RSppq"
)

for key, value in project_tags.tags.items():
    print(f"{key}: {value}")
```

The response takes the same form as the one for setting tags: a `project_tags` object with `claude_project_id` and a `tags` map. A project with no tags returns `tags` as `{}`, so the loop prints nothing. The Enterprise Admin API key needs `read:project_tags` for `GET` requests, and the SDK supplies the `ce-project-tags-2026-10-09` beta header.